When a response carries `runner_pool_restricted`, the Claude Tag API (beta, Claude Enterprise organizations only) has refused, with status `400`, to put a channel or workspace on a restricted runner pool or to take it off one. The message is one of these, where "place" means a channel or workspace:

```text
settings.environment_id: names a restricted runner pool, which an organization owner chooses in claude.ai
```

```text
settings.environment_id: this place runs on a restricted runner pool, which an organization owner changes in claude.ai
```

Ask an organization owner to make the change in claude.ai.